A law school clinic supervisor spent an afternoon configuring a community add-on for her students. The semester is over and she wants it to stop running, but she expects to need it again in the autumn with the same settings.

Full removal is the wrong fit. The `uninstall` skill in the Legal Builder Hub, a plugin in Anthropic's claude-for-legal repository for installing community legal skills, deletes a skill's files. When a user wants to stop a skill from running but keep the files, for example to re-enable it later or to preserve its configuration, the `uninstall` skill tells Claude to suggest this command instead:

```
/legal-builder-hub:disable
```

The detailed disable and re-enable workflows live in the hub's `skill-manager` reference skill.